Two sets of rates apply to one Claude API response when the beta advisor tool is called: the executor model's rates for its own work, and the advisor model's rates for the consultation, which runs as its own sub-inference. To tell which tokens belong to which model, walk through the `usage.iterations[]` array. Price an iteration marked `type: "message"` as executor usage. Price one marked `type: "advisor_message"` as advisor usage, taking the advisor's identity from that iteration's `model` field.